**"The AI marketing platform for growing businesses"**

The words "the AI marketing platform for growing businesses" appear on a page in the Claude marketplace, where they name the type of product being connected to Claude and its intended audience. The product they refer to is ActiveCampaign. The wording is a claim made by the ActiveCampaign connector's listing, found at claude.com/marketplace/plugins/activecampaign-connector.